A data engineer runs the same request twice through her tool-using agent and sees cache writes on the second run. She suspects that caching is broken. In the Claude Agent SDK this pattern is normal. On a cold cache, the first run shows mostly `cache_creation_input_tokens` and the second mostly `cache_read_input_tokens`. The tool-calling loop makes multiple API requests per query, each extending the cached prefix, so creation does not reach zero on repeats. It should shrink while reads grow. This Python check shows the trend:

```python
from claude_agent_sdk import ClaudeSDKClient

async def check_cache(options):
    for i in range(2):
        async with ClaudeSDKClient(options=options) as client:
            await client.query("Coffee, $6")
            messages = [m async for m in client.receive_response()]
        usage = messages[-1].usage or {}
        print(i + 1,
              usage.get("cache_creation_input_tokens", 0),
              usage.get("cache_read_input_tokens", 0))
```

`options` is her `ClaudeAgentOptions`. If earlier calls with those options already warmed the cache, even the first run shows substantial reads.